Halfway through a thirty-worker review of a music notation editor, the developer presses Ctrl-C to leave for a meeting. Starting over would mean paying again for everything that had already finished.

A result journal solves this in Anthropic's orchestration mode example for the Claude API (Python SDK, `claude-opus-5-6`). The journal is a local JSON file of finished subagent results, consulted before each subagent (a parallel worker) is dispatched. It makes the fan-out idempotent and resumable: rerun after an interruption, and only the subtasks that never completed are recomputed.

```python
result = journaled(prompt, lambda: run_subagent(model, prompt))
```

`journaled` returns the recorded result for a prompt or computes and saves one. Deduplication works across runs only, so duplicate prompts inside a single fan-out wave are not merged. To discard recorded results and start fresh, delete the journal file.